Hana reviews risks for a consultancy whose staff often work from client offices and hotel networks. One consultant admits to switching off certificate checks on his laptop to get past a stubborn connection error. Hana asks whether that affects the company's central Claude Code policy.

It can. The consultancy uses server-managed settings, available on Claude for Teams and Claude for Enterprise, which Claude Code downloads over a connection to `api.anthropic.com` at startup and refreshes hourly during a session. Because the policy travels over the network, traffic that is intercepted or redirected, or a client with TLS validation disabled, can end up with settings that differ from what the Owner published.

This is one of the reasons server-managed settings count as a client-side control and not a security boundary. For stronger enforcement, Hana can recommend endpoint-managed settings on devices enrolled in a mobile device management (MDM) solution.